**Four slips to look for in Go code for Managed Agents vaults and repositories**

The Go SDK's Claude Managed Agents calls (under `client.Beta`) use similar-looking structs whose details differ. A vault stores credentials for MCP servers, and a session resource is something mounted on a session, such as a GitHub repository.

**1. Treating both `DisplayName` fields alike.** `anthropic.BetaVaultNewParams` takes `DisplayName: "Alice"` directly. `anthropic.BetaVaultCredentialNewParams` takes `DisplayName: anthropic.String("Alice's Slack")`.

**2. Writing scopes as a slice or a bare literal.** In `anthropic.BetaManagedAgentsMCPOAuthRefreshParams`, the refresh settings of a new OAuth credential, the correct form is `Scope: anthropic.String("channels:read chat:write")`, one wrapped and space-separated value. Its neighbors `TokenEndpoint`, `ClientID` and `RefreshToken` stay unwrapped.

**3. Wrapping the wrong repository field.** Of the three fields below, only the mount path is wrapped:

```go
repo := &anthropic.BetaManagedAgentsGitHubRepositoryResourceParams{
    URL:                "https://github.com/org/repo",
    MountPath:          anthropic.String("/workspace/repo"),
    AuthorizationToken: "ghp_your_github_token",
}
```

**4. Passing the parent ID to an update call.** Creating a credential and listing resources both start from the parent, so `vault.ID` follows `ctx` in `Vaults.Credentials.New` and `session.ID` follows `ctx` in `Sessions.Resources.List`. Updates reverse this arrangement:

| Call | Argument after `ctx` | Parent ID in params |
|---|---|---|
| `Vaults.Credentials.Update` | `credential.ID` | `VaultID` |
| `Sessions.Resources.Update` | the resource's ID | `SessionID` |